**Go SDK names for Claude async tools**

`OfWaitTool20261101` is the field that holds the wait tool in a `tools` entry of the Claude Go SDK, and its value is a pointer to `anthropic.WaitTool20261101Param`. Claude calls this tool when it can only wait for a slow call's result. `anthropic.ToolResultBlockParamStatusRunning` marks an `anthropic.ToolResultBlockParam` as an interim answer, with the final one to follow. `option.WithMaxRetries(10)` gives the client 10 retries.

```go
anthropic.NewClient(option.WithMaxRetries(10))
// entry in tools
{OfWaitTool20261101: &anthropic.WaitTool20261101Param{MaxWaitSeconds: anthropic.Int(600)}}
// field of anthropic.ToolResultBlockParam
Status: anthropic.ToolResultBlockParamStatusRunning
```